A throwaway `ListMethods.java` sits in the repository of a brewery's tasting-notes generator. Its only job is to use Java reflection (inspecting classes at run time) to print every member of the Anthropic Java SDK classes the developer is unsure about. Running it means a build, and the first build is slow enough that many environments push it into the background, leaving the developer or a coding agent stuck polling for it to finish.

Do not compile and run such a program. Find the names straight from the jar:

```bash
jar tf <anthropic-java-core jar> | grep -i <term>
javap -classpath <jar> com.anthropic.models.messages.MessageCreateParams
```

Then write the real Claude API code with the names found. If one member is wrong, the compiler's `cannot find symbol` error points at it, and that line can be corrected.